**Which delete failure leaves everything as it was?**

Code that retires a customer-owned Amazon S3 bucket from Enterprise Frontier Safeguards (EFS, in beta) should recognize the failure after which nothing has changed and a later attempt is the right move. It can arise when you ask the Claude Admin API to delete the External Storage, meaning Anthropic's record of the bucket, while the bucket is `draining` (detached from its last workspace). The error with that meaning is a 503.